Between turns is the right moment to switch a Claude API conversation from adaptive thinking back to a fixed thinking budget. This applies to Claude Opus 4.6 and Claude Sonnet 4.6, which support the rollback. Once an assistant turn has ended, change `thinking.type` from `"adaptive"`, where `output_config.effort` governs depth, to `"enabled"`, and add the budget for the turn that follows. The Python SDK argument then reads:

```python
thinking={"type": "enabled", "budget_tokens": 10000}
```

The field being restored is `budget_tokens`, and the mode it belongs to is extended thinking, deprecated on these models.